**Redrawing a gift pyramid with a constraint**

A constrained redraw is a follow-up request in the Claude app in which the user asks Claude to rebuild a fundraising gift pyramid under a limit. An example prompt is: "Redraw this assuming our lead gift tops out at $250K. What does that do to the rest of the pyramid, and where does the pressure move?" The lead gift is the largest donation, at the top tier. Because the top of the pyramid carries most of the weight, capping it changes everything below.